**Q: Our "user hit their token limit" alert fired twice for the same person this morning. We run Claude Desktop on 3P. Is that a bug?**

No, that can happen. The event behind your alert is `custom3p_token_limit_reached`, which Claude Desktop on third-party (3P) sends on the `claude-desktop` stream of its OpenTelemetry export in version 20.12914.0 or later. It means a user reached the token limit that you set, and it carries the tokens counted, the limit itself, and the minutes remaining until the limit resets.

A device can send the event more than once within the same window, for example after the app restarts. Build the alert so that it counts each user once instead of counting events.